**From faster attacks to reviewed patches: the argument of Anthropic's "The State of Cybersecurity" webinar**

The announced content of Anthropic's webinar "The State of Cybersecurity: What Frontier AI Changes for Security Leaders" (Nov 5, 2026) can be read as moving through three levels: the threat, the security program and the codebase.

At the level of the threat, Anthropic's position was that AI is now a tool attackers use both to discover software vulnerabilities and to exploit them. Defenders consequently face pressure to locate and repair those flaws sooner. Anthropic's speakers were to draw on the company's published threat research to show how attackers use AI.

The program level follows from the first. According to Anthropic, this pressure alters two things about a security program: the way it sets priorities and the way it measures its teams. The webinar was therefore announced as covering what security leaders are changing in response, and how a program can be updated for faster attacks. Service-level agreements (SLAs) and incentives that encourage teams to scan for vulnerabilities were named as part of that topic.

The last level concerns the code itself. Security teams use Claude Security to scan codebases and then review the patches it suggests, and the session was announced as showing that work. Anthropic also said attendees would learn practical first steps for vulnerability management with Claude, "from scanning code to reviewing suggested patches."